**Q: What does the final Sonnet decision call look like in the Claude Cookbook's decomposed claims agent, and how do I read the verdict?**

"Cost Optimization on the Claude API" (August 9, 2026) uses one Messages API call through Anthropic's Python SDK:

```python
r = client.messages.create(
    model=SONNET,
    max_tokens=2048,
    thinking={"type": "adaptive"},
    output_config={"effort": "medium"},
    system=RULE_CARD,
    tools=terminal_tools,
    messages=[{
        "role": "user",
        "content": f"Claim {claim['id']}: {claim['summary']}\n\nFindings:\n"
        + "\n".join(facts),
    }],
)
verdict = next((TERMINAL[b.name] for b in r.content if b.type == "tool_use"), "NONE")
```

`SONNET` is the notebook's model constant, `RULE_CARD` holds the condensed decision rules, `terminal_tools` contains the final-action tools, and `facts` lists the Haiku subagents' findings. The verdict comes from the first `tool_use` block, looked up by tool name in `TERMINAL`, with `"NONE"` as the fallback when no tool was called. The call omits `tool_choice`, since forcing a call suppresses the thinking pass.